**Putting your own controls on the Claude Code screen**

Lucia writes technical manuals with Claude Code and keeps a second window open for a checklist that she ticks off by hand. She'd like that checklist next to the conversation, with somewhere to type a note. She also finds the tool call rows hard to scan.

A mod handles both wishes. This kind of Claude Code plugin, built from JavaScript or TypeScript event handlers, can draw an interface that she can actually use: a pane beside the transcript or a band above the prompt, with tabs, buttons, and text fields. It can also replace or restyle parts that Claude Code draws itself, such as a tool call's row or the spinner. Lucia doesn't have to write the code. If she describes the pane and the restyled rows in a Claude Code session, Claude writes the mod.